An IT administrator at a publishing house has finished assessing an AI agent's risks and now must decide how much access to give it and how many staff should get it first. Jason Clinton, Anthropic's Deputy CISO, pairs his four risk questions with the principle of least agency: grant the narrowest capability that still completes the task. In his CISO guide to agentic AI he says the four answers describe the risk, while least agency says what to do with it; Anthropic's Zero Trust for AI Agents white paper covers the topic further. For the rollout, Anthropic's default posture is admin-paced: enable a small group, watch the telemetry, and then expand access. Following that approach, the administrator would strip out unneeded capabilities and start with one small team.